**Can I just tell the law-student plugin to change a preference in plain English?**

Yes. The closing note of the cold-start-interview skill, the setup interview for the law-student plugin in Anthropic's claude-for-legal repository, tells students that this option is always open. It gives two sample requests, "update my playbook to prefer X" and "change my escalation threshold to Y", where X and Y stand for whatever you want. According to the note, the relevant skill will write the change, so you don't need to make the edit by hand. It is one of several ways the note lists for adjusting your practice profile, the configuration file that setup writes about you. The others include re-interviewing one part of the profile and editing the config file directly.